A student writing her first Claude Code mod opens its pane and finds it blank. The mod loaded, so she can't see why nothing is drawn.

An empty pane or band, or one showing Claude Code's usual content, means the tree her hook returned didn't validate. A `hook skipped` line gives the mod and the reason. It appears in the transcript when she starts an interactive session with `--plugin-dir`:

```text
first-mod: ui.render hook skipped: returned the wrong shape (a tree Pane refuses: Box prop "flexDirection" must be one of row, column, row-reverse, column-reverse)
```

She corrects whatever the reason names, here the `flexDirection` value. If the reason is truncated, she writes a debug log with `claude --debug` and searches it for `a hook returned a tree that does not validate` to read the remainder. A line such as `ui.render (Pane) refused:` points to a size limit instead.